Students using a homework-help app attach whiteboard snapshots, PDF handouts and plain-text notes. The developer has started writing three unrelated Python helpers, one per format, to pass these stored attachments to Claude.

One helper is enough with Claude Platform's Files API, where a file is uploaded once and referenced by ID. In Messages API content blocks, the source always has the same shape, `{"type": "file", "file_id": ...}`. Only the outer block type varies: `"image"` for images, `"document"` for PDFs and text documents.

```python
def file_block(file_id, is_image):
    return {
        "type": "image" if is_image else "document",
        "source": {"type": "file", "file_id": file_id},
    }
```

A snapshot gets an `image` block, and both the handout and the notes get `document` blocks. The `file_id` is the `id` returned by `client.files.upload(...)`. The Files API is out of beta, needs Python SDK 0.124.0 or later, and is unavailable on Amazon Bedrock and Google Vertex AI.